Fatima wrote a script for her robotics lab that posts a message whenever someone edits the endpoint receiving their Anthropic traces. It fired after a deploy that seemingly changed nothing, yet stayed quiet through a night of failed deliveries.

Her script watches `updated_at`, from the Anthropic Terraform provider's `anthropic_telemetry_destinations` data source. The field is the time of the last change to a destination's configuration or state. Changes to `delivery_health`, the record of recent delivery results, don't change it, which explains the quiet night.

An update that sets a header value always changes `updated_at`, even when the value is the same as before, so a deploy that re-sets a header triggers her message. Workspaces have their own rule: adding or removing a single workspace on the destination's list doesn't change the timestamp, but an update that changes the list does.